Adding the following dependency to `Package.swift` brings in code that is licensed under Apache 2.0:

```swift
dependencies: [
  .package(url: "https://github.com/anthropics/ClaudeForFoundationModels.git", from: "0.1.0")
]
```

The dependency is the Swift package that lets an app pass Claude as the model for a session in Apple's Foundation Models framework. It is named Claude for Foundation Models and is currently in beta.